**A colleague told me Anthropic's prompting tutorial can also be taken as an AWS workshop. True?**

Your colleague is right. "Prompt engineering interactive tutorial" is the second course in Anthropic's anthropics/courses GitHub repository, and the README links to an AWS Workshop version of it:

```
https://catalog.us-east-1.prod.workshops.aws/workshops/0644c9e9-5b82-45f2-8835-3b5aa30b1848/en-US
```

Anthropic describes the course as "a comprehensive step-by-step guide to key prompting techniques." In the suggested order of the repository's five courses, it follows Anthropic API fundamentals and precedes Real world prompting, the course on incorporating prompting techniques into complex prompts.